**Cost control for unattended agents**

An agent that nobody is watching has no natural stopping point on cost. It may start on a cron schedule, fire from a webhook, or coordinate a long multiagent job whose fan-out is unknown until the data arrives. For runs like these on Claude Managed Agents, the fitting safeguard is a session budget: a maximum list cost attached at `sessions.create` under the `managed-agents-2026-04-01` beta. Once spending reaches that maximum, the session pauses with its files, tool state, and conversation intact until someone raises the cap.